Omar's alert says that no MCP servers are connected in Claude for M365, yet analysts are using the servers from the deployment's configuration without trouble. His company connects through Google Cloud Vertex AI, and the alert reads traces from its OpenTelemetry collector.

The zero is expected. The root span of each user turn, `agent.query`, carries the MCP connection counts. The add-in takes them, along with the three `mcp.fetch_*` attributes, when it finishes loading the connectors of the user's Claude account. They cover every MCP server that is connected or has failed at that moment, including servers from the deployment's configuration.

On a third-party platform connection, including one managed from the Enterprise Admin Console, the add-in does not load a Claude account's connectors. The counts then read 0 even while MCP servers from the deployment's configuration are connected, so Omar's alert cannot rely on them.